**Briefing: the Zoom plugin's guide to SDK wrappers and GUI integration**

Anthropic's knowledge-work-plugins repository on GitHub contains a partner-built Zoom plugin, a Claude plugin for planning, building and debugging Zoom integrations. Among its use-case guides is "SDK Wrappers and GUI Integration", stored in the plugin at `skills/general/use-cases/sdk-wrappers-gui.md`. It covers building custom language wrappers and GUI (graphical user interface) applications with the Zoom Meeting and Video SDKs.

**The problem it addresses.** According to the guide, the native Zoom SDKs are written in C++. A developer who wants to call them from another language, or use them with a GUI framework, needs either a wrapper or direct integration.

**The three routes it lists.**

- Windows: a C++/CLI wrapper exposed to C#, for WPF, WinForms and .NET apps.
- Linux desktop: native C++, for Qt and GTK apps.
- Linux without a GUI: direct C++, for headless bots and server-side use.

**The Windows design.** For C#/.NET, the guide stacks three layers. At the top sits the C# application, built with WPF, WinForms or .NET. In the middle is the C++/CLI wrapper, `zoom_sdk_dotnet_wrap.dll`. At the bottom is the native Zoom SDK, `videosdk.dll` or `sdk.dll`. Two different boundaries separate them: the managed/unmanaged boundary lies between the C# application and the wrapper, and a native C++ interface lies between the wrapper and the SDK. A call from C# therefore crosses the managed/unmanaged boundary into the wrapper first, and the wrapper then reaches the SDK through native C++.